Of all the models that can think between tool calls, two carry an extra condition wherever they are hosted. They are Claude Haiku 4.5, with ID `claude-haiku-4-5-20251001`, and Claude Opus 4.5, with ID `claude-opus-4-5-20251101`. Neither interleaves unless the request uses both the beta and extended thinking, and extended thinking is deprecated. The feature is interleaved thinking, and its beta header is `interleaved-thinking-2025-05-14`.